`Model` is an enum-like class in the Anthropic Java SDK for the Claude API, and classes of this kind have no builder and no `toBuilder()` method. A value is obtained in one of two ways. The first is a constant defined on the class, such as `Model.CLAUDE_OPUS_5_6`. The second is the `of()` method, which covers any value that the class doesn't define as a constant.

```java
MessageCreateParams params = MessageCreateParams.builder()
    .maxTokens(1024L)
    .addUserMessage("Hello, Claude")
    .model(Model.CLAUDE_OPUS_5_6)
    .build();
```